**File naming in the action-creator skill**

The `action-creator` skill in Anthropic's Email Agent Demo sets a naming convention for action files: kebab-case (lowercase words joined by hyphens) that reflects the user-specific operation. It contrasts specific names with generic ones:

- `send-payment-reminder-to-acme.ts`, not `send-email.ts`
- `forward-bugs-to-engineering.ts`, not `forward-email.ts`
- `archive-newsletters-from-techcrunch.ts`, not `archive-emails.ts`
- `summarize-weekly-updates-from-ceo.ts`, not `summarize-emails.ts`

The skill marks as important that templates be specific to the user's actual workflows, vendors, teams and processes.